Elena maintains the plain HTML help page for a bicycle rental service and has been asked to add live assistance. She needs to know which script the page pulls in and what name her code calls afterward.

In the Zoom plugin's customer support co-browsing guide (anthropics/knowledge-work-plugins on GitHub), the customer page loads the Zoom Cobrowse SDK with a loader snippet in the page head. It injects a script whose URL includes the SDK key and ends in `2.13.2`, and it exposes the global `ZoomCobrowseSDK`:

```html
<script type="module">
  const ZOOM_SDK_KEY = 'YOUR_SDK_KEY';
  (function(r, a, b, f, c, d) {
    r[f] = r[f] || { init: function() { r.ZoomCobrowseSDKInitArgs = arguments }};
    var fragment = a.createDocumentFragment();
    function loadJs(url) {
      c = a.createElement(b);
      d = a.getElementsByTagName(b)[0];
      c["async"] = false;
      c.src = url;
      fragment.appendChild(c);
    }
    loadJs(`https://us01-zcb.zoom.us/static/resource/sdk/${ZOOM_SDK_KEY}/js/2.13.2`);
    d.parentNode.insertBefore(fragment, d);
  })(window, document, "script", "ZoomCobrowseSDK");
</script>
```

Elena replaces `YOUR_SDK_KEY` with her own key.